Callers to a theater's automated phone line hang up after a short silence. The line calls the Claude API through Anthropic's SDK, and the developer spent a week trimming prompts without ever opening the client configuration. A few calls still sit in silence long after the caller has gone.

Prompt trimming shortens the typical wait but doesn't bound the slowest requests. The SDK client's timeout and retry settings are a lever for those, and they should be checked against the application's latency target, here the silence a caller will tolerate. The errors documentation says which failures are retried.

A timeout belongs above what healthy requests need, because a stop that fires costs an answer, and it is judged on the worst case rather than the median. Keeping headroom under the rate limits completes the check, so that retries after 429 errors don't become the slow tail.